Background sessions in Claude Code whose scheduled task is gone behave differently from version 2.1.290: they move to Completed about 20 seconds later, and they can be updated or shut down when idle. Permission prompts from background agents were also improved in that release, and they now show Ctrl+X Ctrl+K, the shortcut that stops all background agents.